A knitting-pattern generator makes crafters wait in silence until a whole pattern arrives, and its developer wants the rows to appear as they are written. Event deltas in Claude Managed Agents (beta, header `managed-agents-2026-04-01`) do this: add `event_deltas[]` to the session stream, and `event_start` and `event_delta` events preview the text. Four limits shape the design:

1. **Best effort.** The server might shed deltas under load, leaving only the opening part of the text.
2. **No replay.** Reconnecting does not bring missed deltas back.
3. **Assistant text on one thread.** Only the thread that the connection reads is previewed, and tool use, tool results and MCP results never are.
4. **Never persisted.** Event history holds no preview events.

The pattern that gets saved should therefore come from the buffered `agent.message` event, which is the authoritative record.